tres-cost-basis, a TRES Finance plugin skill for Claude Code, depends on the TRES Finance MCP connector, as its front matter states:

```yaml
compatibility: "Requires TRES Finance MCP connector"
```

Every call the skill makes goes through the `user-tres-finance` MCP server. The skill also sets a naming rule: all variable keys and nested input fields must be written in camelCase, so the correct key is `assetClassId` and not `asset_class_id`.